Two needs lead to two different tools on Claude Platform. If the output must be consistent but needs more freedom than a schema permits, prompting techniques such as an exact format description or sample outputs are the fit. If the output is JSON and must match a schema, with no extra flexibility required, prompting gives way to a feature built for that job: structured outputs, used on a Claude model that supports it.